**Lab exercise: measuring a document-reading agent on Claude Opus 5.6**

**Setup.** You maintain an agent on the Claude API that answers questions about equipment manuals using search and document tools. It does no coding. On some tasks with such tools, Claude Opus 5.6 can read more than Claude Opus 5.5 does, occasionally more than the task needs. This exercise checks whether that affects your agent and whether the remedy is worthwhile.

**Step 1: establish a baseline.** Run a set of your real tasks with `output_config.effort` at `medium`, the default. Effort is the main control over how much Claude Opus 5.6 thinks. Record quality, tokens and cost per task.

**Step 2: vary effort.** Repeat at several other levels, including `low`. Don't reuse conclusions from Claude Opus 5.5, since the same level doesn't yield the same amount of thinking on the newer model.

**Step 3: inspect the reading.** Look for tool outputs that the task didn't need. If you find none, stop here.

**Step 4: apply the instruction.** Place this at the start of the system prompt and rerun:

```text
Keep each tool output small. Use narrow search terms and print only the few lines or the one section you need. Widen only if the first look misses. The reader sees only your final answer, not your research, so anything you found and left out is lost to them.
```

**Step 5: compare.** When Anthropic tested this text, needless research dropped and cost on document and research tasks fell by 10–33 percent. Scores on web research and workflow evaluations also fell slightly, so grade answer quality as well as spend.

**Limit of the exercise.** The Step 4 text isn't recommended for coding, so don't repeat that step on a coding agent.